**Pull request: add a Voyage AI embedding module (Python)**

*Summary.* This change adds two helpers that turn text into embedding vectors with Voyage AI's `voyage-4` model.

```python
import voyageai

vo = voyageai.Client()

def embed_corpus(documents):
    return vo.embed(documents, model="voyage-4", input_type="document").embeddings

def embed_query(query):
    return vo.embed([query], model="voyage-4", input_type="query").embeddings[0]
```

*Why two helpers.* Stored text and search text play different roles in retrieval, and `input_type` declares which one applies: `"document"` for the corpus and `"query"` for the question. `embed_query` also handles putting the one string in a list and taking the first vector back out.

*Dependency.* Install the official package with `pip install -U voyageai`. Our key is a MongoDB Atlas model API key, which releases before 0.3.7 can't use.

*Configuration.* Run `export VOYAGE_API_KEY="<your model API key>"` before starting, since the argument-free constructor looks up that variable. The `api_key` argument, as in `voyageai.Client(api_key="<your model API key>")`, would also work, but I kept the key out of the code.

*For reviewers to verify.*

1. Shape: passing two texts to `embed_corpus` should give a list of two vectors, each 1024 floating-point numbers long. I left the other arguments that `embed()` accepts unset.
2. Retrieval: reproduce the quickstart from Claude Platform's embeddings guide. It embeds six short, unrelated documents with `voyage-4` and asks "When is Apple's conference call scheduled?". The document retrieved there is the fifth, about Apple's call on fourth fiscal quarter results.